**Troubleshooting: reasoning is lost after a conversation is saved and reloaded**

*Applies to Claude API models with preserved thinking, including Claude Fable 5.2, Claude Mythos 5.2 and Claude Haiku 5.5.* On these models a `thinking` block's `signature` ties it to the conversation that produced it. A mismatch drops the later reasoning (`drop_block`) or fails the request (`error`).

**Symptom.** A conversation works while it stays in memory, then breaks once it is loaded from storage.

**Check how the replay is built.** When a conversation passes through a database or an ORM, see whether the next request uses the stored wire JSON or rebuilds messages from the application's objects. Rebuilding can alter what was originally sent.

**Check what runs at startup.** A restart, a resume, a deploy or a new template version may render the system prompt or the opening message afresh.

**Check the serializer's empty-value rule.** The `thinking` text of a block is empty by default, and the `signature` is what carries the reasoning. Code that skips blocks whose text is empty is filtering out thinking blocks, even though nobody intended that.

**Check how thinking text is stored.** Truncating or re-wrapping it modifies the block, and a modified thinking block produces a 400 of its own.

**Check ordering and retry logic.** Look for code that filters or reorders `thinking` or `redacted_thinking` blocks. Also look for a handler that answers a 400 by stripping the blocks and retrying without recording that it did so.

**Check the lookup key.** With shared session keys or multiplexed users, the loader can return a block from another conversation. That block was signed for a different history and fails the check.